The Claude Connectors directory lists connectors from Anthropic and other providers, but it isn't the limit of what Claude can be linked to. A connector is a link between Claude and an outside app or service. When a service has no listing in the directory, the user can still add it as a connector, on the condition that they have the service's server URL.